**I saw our legal team capture their review standards with Claude. I'm in finance. Is that approach just for lawyers?**

It isn't limited to legal work. The legal version has Claude turn a playbook and templates into a standards guide and instructions for a Claude Project, where uploaded materials are referenced in every conversation. The underlying idea, capturing established practices so that work with Claude stays consistent, applies to any domain with established practices. A finance team like yours can capture its reporting standards. Marketing teams can document brand voice, and research teams can codify their methodology.